**How to list the Claude and Claude Console accounts on a verified domain**

A verified domain is a company domain that has been verified at the level of a parent organization, the entity that stores single sign-on (SSO) settings shared across Claude or Claude Console organizations. The "Domain memberships" view reports on these domains: it shows the existing Claude and Console accounts associated with them and how the domains are used across Claude organizations. You can open it from either product.

From Claude:

1. Open the Organization and access section at claude.ai/admin-settings/organization.
2. Find the Domains section and click "Domain memberships".
3. Review the information, or download the details.

From Claude Console:

1. Open the Identity and access section at platform.claude.com/settings/identity.
2. Click "Domain memberships" in the Domains section.
3. Read the details there, or download them.

Downloads come in two formats, CSV and JSON. The button label and the Domains section are the same in both products, while the name of the surrounding section and its address differ: Organization and access in Claude, Identity and access in Console.

The Console route depends on the Console organization having a parent organization, which is not created automatically for Console. If you also have a Team or Enterprise plan and can't open the Console address, an Owner on that plan can initiate a merge to link the Console organization. If you have no Team or Enterprise plan, contact Anthropic's Sales team to request a parent organization, after which the Identity settings page appears in Console.